# The shape of `SandboxSettings` in the TypeScript Agent SDK

A sandbox restricts what executed commands can do. In the TypeScript Agent SDK, an application describes it with a `SandboxSettings` object, supplied as the `sandbox` option of `query()`. The object both switches command sandboxing on and carries the network restrictions. The switch is `enabled`, whose default is `false`, so commands run without a sandbox until it is `true`.

Three fields hold nested configuration, and each is `undefined` when omitted. `network` takes a `SandboxNetworkConfig`. `filesystem` takes a `SandboxFilesystemConfig`, which expresses read and write restrictions. `ripgrep` has the type `{ command: string; args?: string[] }` and points sandbox environments at a custom ripgrep binary.

Reporting is adjusted through `ignoreViolations`, a `Record<string, string[]>` that is also `undefined` by default. It names violations to leave out of the sandbox's violation report. A key matches part of a command, with `*` standing for every command, and its value is a list of text to match in a violation line:

```typescript
sandbox: {
  enabled: true,
  ignoreViolations: { "*": ["/etc/hosts"] }
}
```

Here any violation that mentions `/etc/hosts` is hidden, whichever command caused it.

Two boolean fields give up some strictness, and both default to `false`. `enableWeakerNestedSandbox` enables a weaker nested sandbox for compatibility. `allowNestedUserNamespaces` lets sandboxed commands on Linux and WSL2 create user namespaces. That second field loosens Bash sandboxing and requires Claude Code v2.1.305 or later. Because the SDK version tracks the Claude Code version that it bundles, the field needs an SDK release with the same patch number or a later one.